**Sending a first prompt to Claude Code from Python**

To ask Claude Code a question from a Python script and print what comes back, iterate over the response messages asynchronously. The replies arrive as an `AsyncIterator`, which calls for an `async for` loop, here inside a `main` coroutine that `anyio` runs. The function producing those messages is `query()`, imported from the Claude Agent SDK for Python.

```python
import anyio
from claude_agent_sdk import query

async def main():
    async for message in query(prompt="What is 2 + 2?"):
        print(message)

anyio.run(main)
```